**`output_config` with a raw schema in the Claude Ruby SDK**

`output_config` is the argument of `client.messages.create` that carries a JSON schema for structured outputs, the feature that makes Claude's response follow the schema. For a raw schema it is a plain nested hash. Its `format` key holds `type: "json_schema"` and a `schema` key, and the schema lists `type`, `properties`, `required` and `additionalProperties: false`.

```ruby
client = Anthropic::Client.new

response = client.messages.create(
  model: Anthropic::Model::CLAUDE_OPUS_5_6,
  max_tokens: 1024,
  messages: [{ role: "user", content: "Extract the name: John Smith wants a demo." }],
  output_config: {
    format: {
      type: "json_schema",
      schema: {
        type: "object",
        properties: { name: { type: "string" } },
        required: ["name"],
        additionalProperties: false
      }
    }
  }
)
```